Summarizing a tool-using Claude agent's history raises two practical problems: where the summary goes in the message list, and how tool calls stay paired with their results at the boundary between summarized and later turns. The Claude API's native compaction covers both. The summary comes back as a content block with its own type, `compaction`, which fits into the conversation natively, and the API manages tool-use pairing across that summary boundary. Both behaviors come with the `compact_20260112` context edit, which is enabled with the beta `compact-2026-01-12`.